**The eval runner and the application's entry point**

The runner is the part of an eval that executes a Claude application against each input example so the output can be graded. It must call the application's actual entry point, the same code that production runs. A runner that rebuilds the Claude call from scratch inside the eval script silently diverges from what production does. Scores from such a runner describe the rebuilt call, so the eval measures the wrong thing.